Searching the Console for a Workspace Admin option to hand to a colleague, an engineer at a solar-panel quoting company finds none. The company runs on Claude Platform on AWS, where the Console has no Workspace Admin role. There, the IAM policy decides who can manage telemetry destinations (the endpoints that receive the Claude API's OpenTelemetry spans) and who can add a workspace to a destination or remove one. To delegate the task, the engineer grants it through IAM. Admin API requests on this platform are signed with AWS credentials and sent to `https://aws-external-anthropic.{region}.api.aws`. Each request can include only the workspaces of your AWS account in the Region that the request goes to, so a workspace in a different Region cannot be part of that request.